**Making self-hosted sessions see memory changes sooner**

When two running self-hosted Claude Managed Agents (beta) sessions share a memory store, one sees the other's change only after both workers have synced. Syncing happens at most once every 15 s by default, and that period can be cut to as little as 5 s if the extra memory-store requests are acceptable. Mind the unit: five seconds is `5` in Python, `5000` in TypeScript and `5 * time.Second` in Go. The `EnvironmentWorker` option is called `memory_sync_interval`, `memorySyncIntervalMs` and `MemorySyncInterval` in those SDKs respectively.